**Q: I'm new to this. What do Anthropic's legal plugins for Claude cover, and are we stuck with their default standards?**

Anthropic's legal plugins are practice-area plugins, and you aren't limited to defaults. A legal plugin combines tools, skills, and integrations to tune Claude to an industry. Anthropic's Claude for legal teams page names three areas that the plugins address: contract review, NDA triage, and compliance workflows. It adds "and more," so the list isn't exhaustive. All of them are configurable to an organization's playbook and risk tolerances, which means your NDA triage can be set to follow your own positions.